A support engineer named Bram uses Claude Code, with sandboxing turned on, to write replies to customer tickets. Asking Claude to send a reply to the clipboard through `xclip` leaves the clipboard unchanged, so he has been retyping the text by hand.

With sandboxing on, utilities such as `xclip`, `pbcopy`, and `wl-copy` can fail to reach the system clipboard from a sandboxed Bash command. Claude Code's `/copy` command takes a different route. It writes to the clipboard from the Claude Code process itself rather than from a sandboxed command, so sandboxing doesn't block it.

Bram needs two steps. He asks Claude to print the reply in its response, and then he runs:

```
/copy
```

The command also writes the copied text to a file and prints the path.